**Q: I've written a fair bit of Terraform, and I assumed `permission_policy` on a tool config in `anthropic_beta_agent` would be a plain string such as "auto". Is that how it comes back?**

No, it is a nested object. In the `anthropic_beta_agent` data source of the Anthropic Terraform provider (public beta), which reads a Managed Agents agent, the `permission_policy` is the permission policy for tool execution. For the `glob`, `grep`, `read` and `web_fetch` configs under `tools.agent_toolset_20260401.configs`, it holds three read-only attributes:

- `always_allow`
- `always_ask`
- `auto`

All three have the type Attributes, and the nested schema of each one lists no fields of its own. For example, `tools.agent_toolset_20260401.configs.grep.permission_policy.always_ask` has nothing documented beneath it.